A developer at a travel startup already stores the description of each tool's inputs as an ordinary key-and-value structure in Python, and he would rather pass it along as is than convert it first. His colleague watches the service's traces and wants to see what kind of refusal occurred without opening separate logs.

Version 2.21.0 of the Anthropic Python SDK, released on 2026-12-14, addressed both. Its types began accepting a plain map for a custom tool's input schema, the definition of the inputs that the tool takes, so he can supply his existing structure directly. The same release added the refusal category to the client's OpenTelemetry spans, the trace records his colleague reads. Upgrading the service to 2.21.0 or later brings in both changes.